Anthropic's email about a revoked or disabled key or a failed daily bucket check is one signal among several, and a platform offering Enterprise Frontier Safeguards (EFS) shouldn't count on it alone. The platform asks customers who have their own bucket to check that new objects keep arriving. On Claude Platform, subscriptions to encryption key events and customer-owned storage events are available as well. Recovery then works as it does for any failed key or failed bucket.